`XDG_CONFIG_HOME`, when set on Linux or macOS, makes the Anthropic CLI (`ant`) use `$XDG_CONFIG_HOME/anthropic` as its config folder. The Claude API SDKs for Python, Java, Ruby and PHP read `~/.config/anthropic/` instead, so they can miss an `ant` login or find an older one. Windows has a similar mismatch: the PHP SDK before 1.11.0 reads a different folder from `ant`.